An on-call engineer sees her Zoom capture service connect twice to the same call and hold on to connections after calls end.

The complete example in the SDK Quickstart of the partner-built Zoom plugin (anthropics/knowledge-work-plugins repository) handles both problems for the `@zoom/rtms` SDK, which receives Zoom RTMS media. It keeps clients in a `Map` keyed by `payload.rtms_stream_id`. A start event is skipped when that stream already has a client, which prevents duplicate connections. A stop event triggers `client.leave()` and deletes the entry, and `onLeave` deletes it too.

```javascript
const RTMS_EVENTS = ["meeting.rtms_started", "webinar.rtms_started", "session.rtms_started"];
const RTMS_STOP_EVENTS = ["meeting.rtms_stopped", "webinar.rtms_stopped", "session.rtms_stopped"];
const clients = new Map();

rtms.onWebhookEvent(({ event, payload }) => {
  const streamId = payload?.rtms_stream_id;

  if (RTMS_STOP_EVENTS.includes(event)) {
    const client = clients.get(streamId);
    if (client) {
      client.leave();
      clients.delete(streamId);
    }
    return;
  }

  if (!RTMS_EVENTS.includes(event)) return;
  if (clients.has(streamId)) return;

  const client = new rtms.Client();
  clients.set(streamId, client);
  client.onLeave((reason) => {
    clients.delete(streamId);
  });
  client.join(payload);
});
```